`GET /v1/compliance/apps/sessions/remote` is an endpoint of Anthropic's Compliance API that lists Cowork sessions started on claude.ai web or mobile. It is available in beta to Claude Enterprise organizations and was announced on August 3, 2026.

```
GET /v1/compliance/apps/sessions/remote
```

This call is the listing half of a pair; a separate endpoint, `GET /v1/compliance/apps/sessions/remote/{session_id}/messages`, returns the transcript of a single session.